When SSH sign-ins that ask for a password, a one-time code, or a key passphrase fail in Claude Desktop, and a saved password no longer lets the app reconnect unaided, the cause can be the program that displays the OpenSSH client's prompts. If the operating system blocked that program, the card reads "This computer won't start Claude's SSH sign-in helper". If it is absent or broken, the card reads "Claude's SSH sign-in helper isn't working on this computer". The program is called the SSH sign-in helper.